**Q: In my TypeScript Claude Agent SDK code, I typed the task inputs as `taskId` and `activeForm`. Surely the stream always uses those exact names?**

It doesn't. A streamed `tool_use` input is the raw shape the model emitted. Claude Code maps `id` or `task_id` to `taskId`, and `active_form` to `activeForm`, before running the tool, but the stream doesn't reflect that repair. Make the fields optional and fall through the variants:

```typescript
const input = block.input as {
  taskId?: string;
  id?: string;
  task_id?: string;
  activeForm?: string;
  active_form?: string;
};
const taskId = input.taskId ?? input.id ?? input.task_id;
const active = input.activeForm ?? input.active_form;
```

The task ID chain applies to `TaskUpdate`, the tool that changes an existing task. The chain for the active label, which describes in-progress work, applies to both `TaskCreate` and `TaskUpdate`.